An architect at a publishing house is mapping three workloads: a manuscript checker on the Claude API, a catalog writer on Google Cloud and a research agent built with Managed Agents. She wants declined requests retried on another model automatically in all three.

Server-side fallback, which reruns a refused request inside the same call through the `fallbacks` field, can cover two of them. It works only on the Messages API. Its supported platforms are the Claude API and Claude Models on Google Cloud (Anthropic managed), and it is in beta on both, so each request carries the `server-side-fallback-2026-07-01` beta.

The checker qualifies, and so does the catalog writer if it uses the Anthropic-managed offering, provided that each runs a supported model. The research agent doesn't: with Managed Agents, the app handles the refused turn another way. On a platform that isn't listed, client-side fallback is the alternative.